**Reading back a Workspace after changing it**

A script that renames a Workspace or edits its tags through the Claude API gets a description of that Workspace in the reply. In an example reply with HTTP status 200, the twelve top-level fields are `id` (for instance `wrkspc_01AbCdEfGhJkLmNpQrStUvWx`), `archived_at`, `compartment_id`, `created_at`, `data_residency`, `display_color`, `external_key_id`, `name`, `tags`, `type` (set to `"workspace"`), `user_profile_id` and `inference_data_privacy`. That object's type is `BetaWorkspace`, and it is the return value of the beta Update Workspace endpoint at `POST /v1/organizations/workspaces/{workspace_id}`.